Imelda manages operations at an architecture studio that shares a Claude Team plan. One designer wants to build an agent of their own, and Imelda needs to work out how much the studio's subscription contributes toward it every month.

The answer depends on the seats. As Anthropic announced on October 7, 2026, Claude Team includes monthly API credits for the Claude Platform of $20 per Standard seat and $100 per Premium seat. The amounts are pooled into one total, and that total is capped at $500 a month.

Suppose the studio has six Standard seats and two Premium seats. That is 6 × $20 plus 2 × $100, or $320 a month in the pool. A larger studio with ten Standard and four Premium seats would add up to $600, but the cap holds its credit at $500 a month.